A Claude request rejected because `"updates"` is an unknown `display` value may be missing the beta `thinking-display-updates-2026-08-18`. That beta enables `thinking.display: "updates"`, and it has to be passed in the form each platform expects. All five platforms carry it: Microsoft Foundry, Vertex AI, Amazon Bedrock, Claude Platform on AWS and the Claude API. The eligible models are Claude Sonnet 5.5 (with adaptive thinking), Sonnet 5.6, Opus 5.5, Opus 5.6, Fable 5, Fable 5.1, Fable 5.2, Mythos 5.1 and Mythos 5.2.